The Legistry connector for Claude, which works with the data of German GmbH and UG companies, treats reading and changing differently. Its listing says Claude calls read-only tools without asking first. Before every change, Claude asks the user for permission. The listing gives two examples of such changes: issuing an invoice and sending a signature link.